**`disableDesktopLocalSessions`**

`disableDesktopLocalSessions` is a Claude Code managed setting that lets admins turn off local sessions in the desktop app. Its reach ends there: according to Anthropic's enterprise guide to securing coding agents (November 23, 2026), local sessions cannot be turned off in the terminal. Cloud sessions, which by default run in an Anthropic-managed environment where each task gets its own VM, have a different control. They are allowed or disallowed through a cloud sessions toggle for the organization, found in claude.ai admin settings.